At a small drug-discovery startup, Priyanka had wired the Claude Science desktop app to NVIDIA's BioNeMo NIM. After the app closed and she moved to Claude Science in Claude, she searched her settings for that connection and came up empty, assuming the move had failed.

The move didn't fail on this point. BioNeMo NIM connections from the old Claude Science desktop app don't come over to Claude, so there is nothing to recover from the move itself. The replacement is a new plugin for NVIDIA BioNeMo NIM, available in the Claude Directory at https://claude.ai/directory/plugins/ccda11ff-a89f-4ea5-978a-c4d053db6028@anthropic-plugin-directory. Priyanka opens that listing and uses the plugin in place of her former connection.